**Some requests to our assertion callback arrive with issuer `cma` instead of our SSO URL. Is self-hosted Claude Managed Agents misconfigured?**

That value is expected. In the request that the server sends to your `oauth_exchange` callback (the service that supplies assertions for short-lived model gateway tokens), `principal` identifies the caller that created the session, and its contents depend on how that caller authenticated.

A session created with the server API key gets this principal:

```json
{"issuer": "cma", "subject": "server"}
```

For a single sign-on caller, `issuer` is that caller's `issuer_url` and `subject` is the caller's subject:

```json
{"issuer": "https://login.example.com/oauth2/default", "subject": "00u1a2b3c4d5e6f7g8h9"}
```

The `cma` requests therefore come from sessions that someone created with the server API key, so handle both forms in the callback.